# Choosing a `continuousAccessEvaluation` value for the local Microsoft 365 connector

Claude Desktop on 3P includes a local Microsoft 365 connector that calls Microsoft Graph from the user's device. Its entry in `managedMcpServers` accepts an optional `continuousAccessEvaluation` field, which controls how long Graph tokens last and how quickly they can be revoked.

| | `enabled` (default) | `disabled` |
| - | - | - |
| Token type | Continuous Access Evaluation-capable | Standard |
| Lifetime | Up to about 28 hours | One hour |
| Revocation in Entra | Within minutes of an administrator revoking sessions or disabling the account | After the current access token expires |

**Is fast revocation the priority?** Keep `enabled`. The longer lifetime doesn't delay a cutoff, since Entra revocation lands within minutes.

**Does the tenant restrict networks?** Under `enabled`, a tenant that enforces an IP named-location or Global Secure Access compliant-network Conditional Access policy sees tokens stop working when they are used outside that network.

**Are standard tokens preferred?** Set `disabled`, and accept that a revoked user keeps access until the one-hour token in hand expires.

**Which app versions are deployed?** The field needs Claude Desktop 1.49585.0 or later. Older versions disregard it and always request standard one-hour tokens, so on those devices revocation waits for expiry whatever the entry says.

**When does a new value take hold?** It covers tokens issued after the connector next starts, and users sign in again. Versions before Claude Desktop 4.29.0 behave differently: nobody is asked to sign in again, and a token that was already issued remains in use until it expires. A user on such a version can get a fresh sign-in at once by selecting **Disconnect** and then **Connect**.